**The Batch API as a Claude cost lever**

The Batch API lowers spend on work where no one is waiting on the response. A tool loop can be adapted to it, if necessary, by flattening: pre-fetching the inputs the loop would have gathered and sending everything as one request. Batching should be skipped when a user is waiting, or when flattening changes how the model reasons.